Output tokens are the billing category for progress updates, the short notes that supported models such as Claude Opus 5.5 write between tool calls. The charge covers the full length of each note, even though the text that an app can show is only a summary. Display makes no difference to it. An app that sets `thinking.display` to `"updates"` (a Messages API beta, `thinking-display-updates-2026-08-18`) and an app that never shows the notes both pay for the updates that Claude writes.